Automatic summarization of a growing conversation happens on the Claude Messages API only for requests that ask for it. To opt in to this beta feature, called threshold compaction, place an edit inside the `edits` array of `context_management` and give it the type `compact_20260112`. These are the relevant arguments to `client.beta.messages.create` in the Python SDK, including the required beta header:

```python
betas=["compact-2026-01-12"],
context_management={"edits": [{"type": "compact_20260112"}]},
```